**Removing a skill version with a gcloud access token**

The command `gcloud auth application-default print-access-token` supplies the bearer token when one version of a skill is deleted through Google Cloud. In this curl example, the project and the workspace are written into the URL path:

```bash
curl https://claude.googleapis.com/v1/projects/$ANTHROPIC_GOOGLE_CLOUD_PROJECT/locations/global/workspaces/$ANTHROPIC_GOOGLE_CLOUD_WORKSPACE_ID/invoke/v1/skills/$SKILL_ID/versions/$VERSION \
    -X DELETE \
    -H 'anthropic-version: 2026-10-21' \
    -H "Authorization: Bearer $(gcloud auth application-default print-access-token)"
```

It is the Google Cloud (Anthropic managed) way to call Delete Skill Version, a Claude API endpoint listed in the beta reference.